**`demo_compact` (Python)**

`demo_compact` is a roughly 25-line Python function in the Claude Cookbook (March 20, 2026) that illustrates compaction, the replacement of a long conversation with its summary.

```python
def demo_compact(client, messages: list[dict], model: str) -> list[dict]:
    """Summarize the conversation and return a fresh message list containing only the summary."""
```

It follows three steps: render the conversation to text, ask the model to summarize it, and replace the old messages with the summary. The return value is a fresh message list holding only that summary. The function is a minimal illustration of the mechanism, and Anthropic's first-party API provides the robust version.